Two friends are naming a dog-walking business and want to know whether the web address they like has been taken. One of them also pointed a domain at her Shopify store yesterday and wonders whether the change took effect.

Each question can be put to Claude through the Domain for Anything by WeInc plugin. The first is "is this domain free?" and the second is "is my domain working?". The plugin lists tools with matching names, `is_this_domain_free` and `is_my_domain_working`. There is a limit on the first question: nothing is bought in the chat. If the name turns out to be free, the friends have to buy it outside the conversation. Once they own it, the plugin can point it at an https page that they already use.